The `endpoint_changes` array of the `claude_desktop_deployment_configuration_updated` activity, in Anthropic's Compliance API feed (`GET /v1/compliance/activities`), lists changed endpoint settings of a Claude Desktop deployment configuration and leaves out host lists that are not URLs. Two such lists are handled differently. The workspace egress allowlist is reported under `local_execution_settings_changed`, another array on the same activity. Extra sign-in redirect referrer hosts are not reported.